Suppose a developer has a script that loops a Claude-based classifier over a folder of prompts, but nothing that scores the answers. The script should stay in use and the prompts, once audited, can serve as test cases, so the new work centers on the grader. This follows from how the `/claude-api build-eval` workflow begins collecting inputs: it asks whether test cases, a grader, or a harness already exist, reuses whatever does, and builds only what is absent.